Fearing a full disk, the developer of a podcast show-notes generator starts drafting a cleanup job for her agent server: remove diagnostic data older than two weeks. Her product runs on self-hosted Claude Managed Agents, meaning that she operates the server, its database, and the sandboxes.

The job would have nothing to remove there. The server keeps no log files, and it stores no traces or metrics. Its log goes to standard error, and traces and metrics, once turned on with the standard OpenTelemetry environment variables, go only where those variables point.

How long each kind of data lasts is decided by the systems that receive it: her log pipeline, her collector, and her tracing backend. The two-week limit belongs in the retention settings of those systems.